After her team lead tidied up their shared configuration, Amara tried one of the ready-made helpers she had used the week before. Claude Code recognized the name but wouldn't run it and said that it was disabled.

The cause is the `disableBundledSkills` setting in Claude Code, which can disable both skills and workflows. The message names the item and the setting responsible, in one of two forms:

```
Skill "<name>" is disabled via disableBundledSkills
Workflow "<name>" is disabled via disableBundledSkills
```

This differs from a typo, which produces `Unknown command: /<name>`. Despite the word "Skills" in its name, the setting is also the one to check when a workflow is blocked. Amara brings the message to her team lead and asks whether `disableBundledSkills` was set on purpose, since that setting is what stands between her and the skill.